# Technical Foundations in the `/seo-audit` Skill

Anthropic's marketing plugin, published in the GitHub repository anthropics/knowledge-work-plugins, includes a skill called `/seo-audit` that reviews a website's search engine optimization (SEO) health. The fourth step of its process is a technical checklist. It evaluates eight foundations that affect crawlability and rankings: page speed, mobile-friendliness, structured data, crawlability, broken links, HTTPS, Core Web Vitals signals, and indexation.

**Page speed.** The skill tells Claude to identify slow-loading pages and to name their likely causes. Three are listed: large images, render-blocking scripts, and excessive redirects.

**Mobile-friendliness.** Four things are examined under this heading: responsive design, tap targets, font sizes, and viewport configuration.

**Structured data.** This check looks for opportunities to add schema markup, the markup that labels what kind of content a page holds. The skill names six types: FAQ, HowTo, Product, Article, Organization, and Breadcrumb.

**Crawlability.** Crawlability concerns whether search engines can reach and read the site's pages. The skill has Claude review the robots.txt configuration, confirm that an XML sitemap is present and accurate, look at canonical tags, and examine how noindex and nofollow are used.

The other four foundations, broken links, HTTPS, Core Web Vitals signals, and indexation, complete the checklist. A user can run this review by choosing the "Technical SEO check" audit type, or receive it as part of a full site audit, which is the default when no audit type is specified.